WorkOS is described in its Claude marketplace listing as "the enterprise-identity platform trusted by leading AI and SaaS companies." The listing says those companies trust it for SSO (single sign-on), Directory Sync, AuthKit user management, RBAC (role-based access control), FGA, Vault and audit logging. According to the same listing, the WorkOS connector brings that control surface into Claude.